An amateur-astronomy planner on Claude Fable 5.2 wants the model to quote times in UTC right after a sky-position lookup. Its developer slips a note into one request and removes it from the next.

That removal breaks preserved thinking, the Claude API check that ties each `thinking` block to every message before it. The reasoning after the note is dropped or the request fails. A turn-scoped system message gives the one-turn effect while staying in the history. With beta `mid-conversation-system-clear-at-2026-08-21`, the app appends it after the `tool_result` message it applies to:

```json
{"role": "system", "clear_at": "next_user_message", "content": "Give all times in UTC."}
```

Every earlier copy stays where it is, byte for byte, and costs no input tokens once cleared. On Sonnet 5.5, a reminder should not follow every tool result, whatever form it takes.